A reporting coordinator is chasing late numbers. She wants to know where reporting stands, which submissions are still missing, and which people are on the teams involved.

The Lumonic plugin for Claude fits this work, since its marketplace listing names summarizing reporting status and identifying missing submissions among its uses. It provides three reporting tools:

```
reporting_entity_status
reporting_period_summary
reporting_reminder_targets
```

For the question about people, it provides two team tools:

```
users_list_cluster_team
users_list_entity_team
```

All three reporting tools start with `reporting_`, and both team tools start with `users_list_`, one ending in `cluster_team` and the other in `entity_team`. Lumonic connects Claude to permission-aware portfolio monitoring and reporting data, and Claude can only access the Lumonic workspaces and data available to the coordinator as the authenticated user.